Users of Anthropic Cookbooks are busy people, partway through learning or building, who want to apply what they read to an immediate need. For that reason a cookbook leaves out subjects such as transformer architecture and probability theory. It likewise skips a full parameter-by-parameter listing and links to documentation where that is needed. Both limits, "not comprehensive explanations" and "not reference docs", come from the cookbook-audit skill in the anthropics/claude-cookbooks repository.